**The "Custom" member role in Claude Enterprise**

"Custom" is the role setting a member of a Claude Enterprise organization must have for custom roles to affect them. Custom roles can define a default model, meaning the Claude model that new conversations start on, but that default reaches only members whose role is "Custom." Members with the User, Admin, or Owner role are not affected by custom roles. Their default model comes from the organization setting, which is managed in Organization settings > Models.